# Code review: an invoice parser using structured outputs in the Claude Python SDK

A pull request adds a function that extracts invoice fields with structured outputs, the Claude API feature that holds a response to a JSON schema. In Python the schema is written as a Pydantic `BaseModel` class.

```python
import anthropic
from pydantic import BaseModel


class Invoice(BaseModel):
    invoice_number: str
    date: str
    total_amount: float
    customer_name: str


client = anthropic.Anthropic()


def extract(invoice_text):
    response = client.messages.parse(
        model="claude-sonnet-5-6",
        max_tokens=4096,
        output_format=Invoice,
        messages=[
            {"role": "user", "content": f"Extract invoice data from: {invoice_text}"}
        ],
    )
    return response
```

**The call is right.** The method is `client.messages.parse`, and the class itself, `Invoice`, goes in as `output_format`.

**The model is supported.** `claude-sonnet-5-6` works with structured outputs, as do `claude-sonnet-5-5`, `claude-sonnet-5` and `claude-sonnet-4-6`. If the team later tries Haiku, the supported IDs are `claude-haiku-5-5` and `claude-haiku-4-5-20251001`.

**Change requested: return the parsed data.** Callers want the invoice fields, which are found in `response.parsed_output`. The last line should be `return response.parsed_output`.

**Change requested: add the purchased items.** The ticket asks for each billed row, and the schema has no field for rows. Models passed as `output_format` can nest, so a second class solves it:

```python
class LineItem(BaseModel):
    description: str
    quantity: float
    unit_price: float


class Invoice(BaseModel):
    invoice_number: str
    date: str
    total_amount: float
    line_items: list[LineItem]
    customer_name: str
```

With `line_items` typed as a list of `LineItem`, every row gets its own description, quantity and unit price, and the call to `parse` needs no edits.